https://docs.rs/anthropic hosts the reference for the Anthropic Rust SDK, the beta async library for the Claude API. Among other things, it lists the Cargo features (optional crate parts) beyond these ten: `admin`, `schemars`, `bedrock`, `aws`, `vertex`, `google-cloud`, `foundry`, `opentelemetry-0_33`, `test-util` and `native-tls`. Its `telemetry` entry also shows how to set up OpenTelemetry spans.